An Admin API key or token is what a program uses as its credential when it manages a Claude organization. Both organization types are covered: Claude Console organizations, which are for building with the Claude API, and Claude Enterprise organizations, which are for using apps such as claude.ai. A Console Admin API key manages the whole Console organization, and only admins create one. An Enterprise Admin API key manages its organization through the APIs that its scopes cover.